**Signing in again while `claude remote-control` is running**

To give a Claude Code Remote Control server a login that it can renew its credential with, sign in from a separate terminal on the machine where `claude remote-control` is running, and use your claude.ai account. This step applies when the server's terminal shows `Remote Control could not renew this computer's connection` and the warning text asks for this sign-in command. The command to type in that second terminal is `claude /login`.